**Tool annotations in the Claude Agent SDK**

Tool annotations are optional metadata that describe how a custom tool (a function you define for Claude to call) behaves in the Claude Agent SDK. Every hint field is a Boolean. In TypeScript, the annotations go in the fifth argument of the `tool()` helper, after the name, description, schema and handler. Python takes them through the `annotations` keyword argument of the `@tool` decorator.

```typescript
import { tool } from "@anthropic-ai/claude-agent-sdk";
import { z } from "zod";

tool(
  "get_temperature",
  "Get the current temperature at a location",
  { latitude: z.number(), longitude: z.number() },
  async (args) => ({ content: [{ type: "text", text: `...` }] }),
  { annotations: { readOnlyHint: true } }
);
```